The launch checklist for a sleep clinic's report extractor has one line: "read our contract." The tool will send patient studies, which are protected health information (PHI), to the Claude API and use structured outputs.

The signed Business Associate Agreement (BAA) is the official source of truth for covered features, and three more checks belong beside it:

1. **HIPAA Implementation Guide** (`trust.anthropic.com/resources`): which features are covered, with detailed configuration and compliance requirements.
2. **Feature eligibility table:** whether each feature listed in it is eligible for HIPAA readiness.
3. **PHI handling guidelines:** features that restrict where PHI can appear.

The third check matters for this tool. With structured outputs, JSON schemas are cached separately without the same PHI protections, so PHI must stay out of schema property names, `enum` values, `const` values and `pattern` regular expressions. Patient-specific information belongs only in message content.